`expansion-update` is a skill in the employment-legal plugin, part of Anthropic's claude-for-legal GitHub repository. It updates the status of an international expansion project that is already in progress. Working from the project's expansion tracker, a file that records each item and its status, the skill recalculates which items are now unblocked, flags anything overdue and brings up the next priorities. It is intended for moments when work has happened since the last session and the tracker has to catch up with the current state.